**`session.jwt_secret` and `session.ttl_hours`**

`session.jwt_secret` is the secret for the bearer tokens that the Claude apps gateway mints, and `session.ttl_hours` sets how long those tokens last. A value for the secret can be generated with `openssl rand -base64 32`. Don't write the result into `gateway.yaml`. Reference an environment variable with the `${VAR}` form, which the gateway resolves at boot; boot fails if the variable is undefined.

```yaml
session:
  jwt_secret: ${GATEWAY_JWT_SECRET}   # openssl rand -base64 32
  # ttl_hours: 1
```